**Cleaning up after initializing a skill**

Most Claude skills will not need every sample file that appears in a newly generated skill folder. The samples under `scripts/`, `references/`, and `assets/` are put there by the `init_skill.py` initialization script as a demonstration of structure. Whatever the finished skill does not need, whether a file or a whole directory, should be removed. This cleanup instruction belongs to Step 4 of the skill-creator skill, in the financial-analysis plugin of `anthropics/financial-services`.